The admin screen of a tutoring app has a dropdown that lets staff choose how much work the homework-help agent puts into its answers. The developer building it needs to know which options to list and what shape to send to Claude Managed Agents when saving the agent, which is the stored configuration of model, prompt and tools.

The dropdown maps to `effort`, a field inside the agent's `model` object. There are five level strings: `low`, `medium`, `high`, `xhigh` and `max`. The field accepts a level in two shapes, so the app can send whichever is more convenient. One is the plain string:

```json
{"id": "claude-opus-5-6", "effort": "high"}
```

The other is an object with the level under `type`:

```json
{"id": "claude-opus-5-6", "effort": {"type": "high"}}
```

Both express the `high` level. For a dropdown whose values are already strings, the first shape needs no conversion.